A teacher who shares a grading-helper plugin for Claude Code edits it most evenings. He doesn't want colleagues to receive half-finished work, and he'd like the plugin to stay off until each colleague switches it on.

Two keys in the manifest, `.claude-plugin/plugin.json`, cover this. Setting the `version` string keeps users on that version until he changes it. The `defaultEnabled` boolean decides whether the plugin starts enabled when the user hasn't set it. It defaults to `true`, so he writes `false`.

```json
{
  "name": "grading-helper",
  "version": "1.2.0",
  "defaultEnabled": false
}
```

He should check how colleagues get the plugin, because `version` doesn't pin three kinds: a plugin with a `command` source, a plugin from a marketplace hosted on claude.ai, and a plugin loaded in place from a marketplace added from a local path.